# Code review: a Claude Code launcher script

This script was proposed as the `CLAUDE_CODE_PROCESS_WRAPPER` launcher, the script Claude Code (v2.1.208 or later, not on Windows) runs with its own command as arguments whenever it starts a process from its binary. `corp-setup` stands for an internal company tool.

```bash
#!/bin/sh
echo "Applying corporate policy"
cd /opt/corp
corp-setup
"$@" &
```

**`echo`:** Remove it. A launcher must stay silent on the terminal and standard output until Claude Code starts. If the session dies before initializing, whatever was printed ahead of the `exec` gets reported as the crash cause. The text also lands in any program reading Claude Code's output, for example a script parsing `claude -p` results.

**`cd /opt/corp`:** Claude Code works in the directory it starts in, so this line can open a session in the wrong project. The `exec` has to happen in the launcher's starting directory.

**`corp-setup`, path:** Call it by absolute path. The launcher's `PATH` can lack the directories a shell profile adds.

**`corp-setup`, input:** If the tool reads standard input, say to ask for a password, it can wait forever and hang the session. It can also consume input intended for Claude Code, and the session may then run without that input and show no error. Redirect from `/dev/null`.

**`"$@" &`:** Forking a child and exiting orphans a Claude Code process that the background service can't track. Agent view marks the session failed with a message naming the launcher, and the service reaps the leftovers. End with `exec "$@"`.

The revised script, assuming `corp-setup` prints nothing:

```bash
#!/bin/sh
/opt/corp/bin/corp-setup </dev/null
exec "$@"
```